**The Claude for K-12 collection on Claude Academy**

Claude Academy groups its material for schools into a collection called Claude for K-12. The collection gathers courses, guides, and classroom workflows, and its stated aim is to support the craft behind great teaching. Its audience is wider than classroom teachers alone: coaches and district teams are named alongside K-12 teachers.

The first item under the collection's "Start here" heading is a course titled "AI Fluency for pK–12 educators." Created in partnership with Teach For America, it helps pK-12 educators build practical AI fluency through the 4D Framework, the framework that organizes the course. The course ties that fluency to two commitments, which are supporting student learning and staying true to the educator's own mission and values. It consists of 10 lessons and 1 quiz, and it takes about 3 hours.

Courses are not the only format in Claude for K-12. A tutorial named "Claude for Teachers in action" follows one elementary school teacher at work. She uses Claude for Teachers to reflect on the lesson she taught each day and to plan the one she will teach tomorrow, and she sets the schedule on which this happens.